Date-stamped model IDs are rare among the current recommended Claude models. Seventeen of the 18 list no full ID at all, and the single one that does is Claude Haiku 4.5, with `claude-haiku-4-5-20251001`. Constructing a dated ID for another model is a mistake, since incorrect IDs cause Claude API errors. The identifier to use for each current model is its alias, the undated name such as `claude-sonnet-5-6` for Claude Sonnet 5.6 or `claude-haiku-4-5` for Claude Haiku 4.5.